An operations manager at an advisory firm keeps an inventory of every add-on the team uses with Claude, and for each one she records the exact names of the tools it exposes. A colleague has asked to add Capital Group's research, so she needs that entry. The Capital Group plugin's page in the Claude Marketplace lists three tools:

```
research___knowledge_get_document
research___knowledge_get_image
research___knowledge_search
```

Each name begins with `research`, followed by three underscores and then `knowledge`, so she should copy them exactly. Alongside the tool names, her entry can note what the Capital Group plugin is for, which is access to Capital Group's latest investment thinking, client-ready articles and charts inside Claude, and that it requires a Capital Group Capital Ideas Pro account.